Mei-Ling is estimating a job for a trade association whose Windows app hosts multilingual member meetings on Zoom. She needs to know which calls exist for switching text on, picking languages and sending typed lines.

The Windows captions guide in the Zoom plugin (a partner-built Claude plugin in Anthropic's knowledge-work-plugins repository) lists six methods on `IClosedCaptionController`, the caption controller of the Zoom Windows Meeting SDK:

```
IClosedCaptionController
    ├── SetEvent(IClosedCaptionControllerEvent*)
    ├── EnableCaptions(bool)
    ├── StartLiveTranscription()
    ├── SetMeetingSpokenLanguage(int)
    ├── SetTranslationLanguage(int)
    └── SendClosedCaption(const zchar_t*)
```

`SetEvent` takes a pointer to the event interface that her listener class implements. `EnableCaptions` takes a boolean, and `StartLiveTranscription` has no arguments. The two language methods, one for the spoken language and one for the translation language, each take an integer. `SendClosedCaption` accepts its text as a `const zchar_t*`. Mei-Ling can match each line of her estimate to one of these calls.